Someone who wants to know what they worked on or decided does not have to piece it together from memory if Claude can consult a record of that work. A plain-language question is enough once such a record is available. The Find Your Great connector supplies this link: it lets Claude read, but not change, the work record that Find Your Great keeps for the user.